Which inference geos a Claude API workspace permits can be stated in two ways. Listing geos in an array, using the values `"global"` and `"us"`, permits those specific ones, while the single string `"unrestricted"` permits every geo. Either form is the value of `allowed_inference_geos`, an optional field nested in the `data_residency` object that the Update Workspace endpoint accepts in its request body.

```json
{
  "data_residency": {
    "allowed_inference_geos": "unrestricted"
  }
}
```